**Easy and hard, compared: "When code is a commodity, what actually matters in product development"**

The description of the Code with Claude London session "When code is a commodity, what actually matters in product development" sorts the work of building a product into an easy side and a hard side. The split comes from three builds that the session covers.

| Side | What the session description puts there |
|---|---|
| Easy part | Code |
| Hard part | Product judgment, context engineering, knowing what to build |

Code stands alone on the easy side, while the hard side holds three items. In the description's wording, the hard part was "product judgment, context engineering, knowing what to build."

The builds behind this comparison differ from one another in kind:

1. The enterprise advisory pipeline is the build described as enterprise work.
2. The multi-city community is the build that rests on MCP (Model Context Protocol) integrations.
3. The SaaS (software as a service) product is the build with a stated timeline, 10 days.

All three are presented as real builds. Although they range from a software product to a community to an advisory pipeline, the session description gives them a single shared verdict about where the difficulty lay, and coding was not where it lay.